**Q: In the Zoom plugin's Linux GTK sample, I assume the Zoom Video SDK library gets picked up by pkg-config along with GTKmm and SDL2. Correct?**

No. In the "SDK Wrappers and GUI Integration" guide from Zoom's partner-built plugin (Anthropic's knowledge-work-plugins repository), pkg-config is used for GTKmm, SDL2 and ALSA. The native Zoom Video SDK library is linked by an explicit path, `${CMAKE_SOURCE_DIR}/lib/libvideosdk.so`. The sample executable, `SkeletonDemo`, links all four in one call:

```cmake
target_link_libraries(SkeletonDemo
    ${GTKMM_LIBRARIES}
    ${SDL2_LIBRARIES}
    ${ALSA_LIBRARIES}
    ${CMAKE_SOURCE_DIR}/lib/libvideosdk.so
)
```

The three `_LIBRARIES` variables match the prefixes given to `pkg_check_modules` earlier in the file. The last entry expects `libvideosdk.so` in a `lib` folder under the CMake source directory.